# Decision Guide: Where Did the Zoom MCP Call Fail?

According to the error reference in the partner-built Zoom plugin for Claude (anthropics/knowledge-work-plugins), a failure with the Zoom MCP server can originate in the MCP protocol layer or in the underlying Zoom API-style behavior behind the tool call. Use the questions below to place the failure and choose a response.

**Does the call return `-32001` with `Access token is required`?** The Authorization header is absent because the plugin's bundled connector has no token. Set `ZOOM_MCP_ACCESS_TOKEN`. After setting it, restart Claude Code or re-enable the plugin.

**Does it return `-32603` with `Call handle error`?** Suspect a missing required parameter or a server-side call handling failure. Check the required arguments against the tool's live schema, then try again.

**Did the call succeed, yet the result contains an error?** The reference warns that some tool calls pass at the MCP protocol layer and still report a downstream Zoom API validation error inside the result payload. Its example is `create_file_with_content`, which can return this shape:

```text
Upstream API returned error status code: 400 ... "message":"invalid param"
```

The cause is an invalid parameter value, such as a bogus `parent_id`. Correct that value and retry. This differs from `-32603`, where one listed cause is a required argument that was never supplied.

**Did a recording call return a resource URL that answers `401`?** The likely cause is that the follow-up fetch omitted the bearer token, meaning the access token sent with the request. Attach the same bearer token to the direct request for that URL.